Only one piece of a Claude structured outputs request is kept: the JSON schema. It stays cached for as long as 24 hours, counted from the most recent time it was used. The prompt and the model's output aren't stored. A tool with `strict: true` is handled the same way, since strict tool use runs through the same grammar pipeline. Covered Models are subject to restrictions. The feature's zero data retention (ZDR) eligibility is listed as qualified.